**Capping sessions that a deployment starts**

Some Claude Managed Agents (beta) sessions are started by a deployment, and these can carry a hard spend ceiling too. No separate format has to be learned: the cap is expressed just as it is when creating a single session, with the amount in whole US cents (`"125"` is $1.25). Each session the deployment launches receives it. The setting to supply on the deployment is `budget`, identical to the session-level one.